A network failure in the middle of a Zoom meeting can close an RTMS (Real-Time Media Streams) bot's WebSocket. The bot detects the close and tries again with exponentially growing waits of 2s, 4s, 8s and so on, giving up after a capped number of reconnection attempts that defaults to 3. The partner-built Zoom plugin's RTMS bot guide, in Anthropic's knowledge-work-plugins repository, sets the 2-second starting delay and the cap with two parameters:

```javascript
reconnect_base_delay_ms: 2000,
reconnect_max_attempts: 3,
```